Claude Duet, Anthropic's proactive agent for work, accepts standing rules from its users. A standing rule is a lasting instruction, such as permission to post updates in a particular Slack channel without asking first. Claude Duet is still designed to ask for the user's approval before higher-risk actions like payments and deletions. Users can also continue to leave feedback in the chat to help improve it.